The status reads `idle`, the request body matches one that worked yesterday, and yet changing the tools of a seed-catalogue assistant fails with a 400 error. The developer at the plant nursery rereads her JSON three times looking for a typo.

One cause to check in Claude Managed Agents (beta) is an open workflow run. A session can be `idle` while a run is still open, and an update to the session's agent configuration returns 400 for as long as that is true. A paused run blocks the update just as a running one does.

Sending `user.interrupt` doesn't help, because an interrupt doesn't end a run. There are two ways forward: send a `user.message` event that asks the agent to stop its runs, or wait until every run has ended. With no run open and the session `idle`, the `tools` or `mcp_servers` update can be sent again.